**The personal-data move rule for withheld instructions**

The data-move rule of the Claude Compliance API's user preferences endpoint (beta, Claude Enterprise organizations only) turns on a start date. When a member started moving a personal account's data into an organization before September 1, 2026 (UTC), the endpoint withholds `conversation_preferences` and `cowork_global_instructions` for that member. Three details do not alter the result: whether a domain claim (a request to move the data or start fresh) was involved, whether the move completed, and whether the destination is within your parent organization.